`.data-table` is the detail table class in the build-dashboard skill of Anthropic's Data Analyst plugin. It fills the available width with collapsed borders and sits inside `.table-section`, which has `overflow-x: auto`. Header cells are uppercase, do not wrap and cannot be selected as text. Hovering over a header cell or a body row turns its background #f8f9fa.

```css
.table-section {
    overflow-x: auto;
}

.data-table {
    width: 100%;
    border-collapse: collapse;
}

.data-table thead th {
    text-transform: uppercase;
    white-space: nowrap;
    user-select: none;
}

.data-table tbody tr:hover {
    background: #f8f9fa;
}
```